You may notice a second ServiceAccount in a Helm-deployed Claude Platform MCP tunnel (research preview) and wonder whether your Workload Identity Federation rule should include it. It need not. That account belongs to the daily CronJob that keeps the server certificate renewed under programmatic access. Since the job works locally and makes no Tunnels API calls, the Kubernetes RBAC permissions granted by the chart are sufficient.